One subscriber to a wine club's chat advisor asks which region a bottle comes from and gets a single line. Another asks how to build a cellar over ten years on a modest budget and gets many paragraphs. The developer wonders whether some setting is changing between requests to Claude Opus 4.8.

Both replies can come from an identical configuration. Claude Opus 4.8 has no fixed default verbosity. It estimates how complex the task is and calibrates response length to that estimate. Simple lookups usually receive shorter answers, and open-ended analysis usually receives much longer ones. The region question is a lookup, while the cellar plan is open-ended.

If the variation suits the club, the prompt can stay as it is. If the product depends on a certain style or verbosity, the developer might need to tune the prompt to ask for it.